**In the back-and-forth when Claude calls my function, which pieces of the exchange actually use up tokens?**

Both halves of the round trip do. A `tool_use` content block is Claude's structured call to your function, and it adds tokens in Claude API responses and in requests alike: it counts when Claude returns it, and it counts in a request that carries it. A `tool_result` content block holds the outcome that your code sends back after running the function, and it adds tokens in requests.

For a weather lookup, the `tool_use` block that names the city arrives in the first response. Your second request then delivers the forecast in a `tool_result` block, and those tokens are part of that second request.